Knowing what a professor tested before is different from knowing what will be tested next, and one skill in Anthropic's claude-for-legal repository is built around that difference. Its premise is that a professor's exams carry fingerprints in the form of repeated hypothetical structures, returning traps and steady subject ratios. It therefore offers only a record of past exam content and an estimate of what may recur based on syllabus coverage, without claiming to know the upcoming exam's contents. That skill is exam-forecast in the law-student plugin, which labels its result a forecast rather than a prediction.